`linkedin-evidence-case-study-post` is a skill in LinkedIn Posts Skills - Automations.app, a plugin on the Claude marketplace. It drafts a truthful LinkedIn case study or results post, working from permission-cleared evidence. The listing names three things the draft includes: a baseline, a denominator and a bounded conclusion.